Buckets in one Google Cloud project, an encryption key in another: that is the layout a fleet-maintenance software company has drawn for the Claude prompts and responses retained for its trucking clients. The engineer assumes the job ends once the resources exist.

Storage setup for Enterprise Frontier Safeguards (EFS) on Claude models on Google Cloud (Google managed), a beta (Preview) feature, has two halves. The platform creates its buckets, plus a key if it wants one, in Google Cloud. It then tells Anthropic to use them.

Three services have to be on first, in every project that will hold a bucket or key:

```bash
gcloud services enable \
  storage.googleapis.com cloudkms.googleapis.com iam.googleapis.com \
  --project=BUCKET_PROJECT_ID
```

With this layout the engineer runs the command twice, once with each project's ID. Both projects also need to be linked in Anthropic's Verification Portal.